A product manager for a clothing store's assistant wants it to remember shoppers' preferences, and asks what limits what gets stored and how the team could block further kinds of values.

In the reference agents of anthropics/commerce-agents, memory has two write paths: the `save_memory` tool and post-turn extraction. Every fact on both passes `validate_fact` in `commerce_common/memory.py`. The key may be at most 64 characters and the value at most 200. The fact must carry one of the three `MemoryCategory` values, and it must pass the `MemoryWriteFilter`, which refuses identifier-shaped values by default. The team has two ways to change the filter. Setting `memory_blocked_patterns` adds patterns to it. Supplying a filter with `checks` replaces it instead of extending it, and `MemoryRuntime.build` is where this is handled.